**Q: Does Anthropic's own compliance staff use AI agents, or do they only review other people's?**

They run their own. According to Deputy CISO Jason Clinton, Anthropic's Governance, Risk, and Compliance (GRC) teams operate agents for tasks such as security-questionnaire responses. Other examples are reading vendor questionnaire responses and subprocessor-change notifications and flagging the ones Anthropic should object to. Clinton raises this in his CISO's guide to agentic AI to answer the observation he hears most from other CISOs: their boards ask them to move fast, and governance work like answering risk questions and mandating controls makes security seem like the bottleneck. His position is that it doesn't have to be.